Hannah owns a currency-formatting library inside a travel company's large repository. Four other teams import it, and she wants to migrate it where it stands without surprising them.

The code-modernization plugin's modernize-preflight command addresses this in Check 6. It calls these inbound dependencies: things outside `legacy/$system` (the folder holding or linking to the code being modernized) that depend on things inside it. Its name for them is the blast radius, since migrating a node in place breaks each of its outside consumers.

The check greps sibling manifests for references into `legacy/$system` and lists the nodes they use. It then says plainly that each node needs an explicit decision before any in-place change, with three options:

1. Keep it buildable for old and new consumers during the transition.
2. Widen the scope to include the consumers.
3. Schedule the break.

Hannah has to pick one of these for her library first.